A wedding caterer looks at the menu-choice sheet that Claude just generated. It looks right in the chat window, and she is about to forward it to two hundred guests without having typed into a single box.

One step should come first. The preview in chat shows the visual design of a PDF form created by Claude, but testing its interactivity requires downloading the actual PDF. With the file open, she should click the fields, try the dropdowns and check the tab order, meaning the sequence in which the Tab key moves from field to field. She shares the form with guests only after confirming that all of it works correctly.